# The Two Usage Report Endpoints in the Claude API, Compared

The Claude API reference lists a resource called Usage Report among its beta organization APIs. It contains two endpoints. Both use the `GET` method, and both paths begin with `/v1/organizations/usage_report/`. They differ in what they measure, how they group the data and how they are labeled.

| | Get Messages Usage Report | Get Claude Code Usage Report |
|---|---|---|
| Method | `GET` | `GET` |
| Path | `/v1/organizations/usage_report/messages` | `/v1/organizations/usage_report/claude_code` |
| Subject | An organization's Messages API usage | Usage metrics for Claude Code users |
| Aggregation | Into time buckets | Daily |
| Label in the description | [Legacy] | None |

**Subject.** The final path segment names what is being reported. The `messages` endpoint covers the organization's use of the Messages API, while the `claude_code` endpoint covers the people who use Claude Code.

**Aggregation.** Each endpoint returns aggregated data, meaning usage combined over a period of time. The Messages report groups usage into time buckets, which are intervals of time. The Claude Code report aggregates its metrics by day.

**Label.** The description of Get Messages Usage Report opens with the tag [Legacy]. The description of Get Claude Code Usage Report carries no such tag.

**Stated purpose.** According to the API reference, the Claude Code report "enables organizations to analyze developer productivity and build custom dashboards."